A paralegal can't get Claude to search the firm's SharePoint, and Dana, the tenant administrator, finds only successful sign-ins for her in the logs. She has started guessing by switching rules off one at a time.

There is a direct way to identify which Conditional Access policy is blocking Claude's Microsoft 365 connector:

1. In the Microsoft Entra admin center, go to Sign-in logs and open the **User sign-ins (non-interactive)** tab.
2. Filter by the affected member.
3. Open the failed entry and select its **Conditional Access** tab, which names the policy that blocked the request.

Dana saw only successes because she was on the interactive tab. That tab holds the member's own browser sign-in, which usually shows as successful, so the block is rarely there.